**Does a default install of self-hosted Claude Managed Agents give me everything the server supports?** *I figured I could install it and run our agent-creation script right away.*

Run the script after some configuration. Five features start in the off state and need a server setting:

- MCP servers
- Git repositories
- Web tools
- Environment variable credentials
- The Files API

You only need to set up the ones that your application uses, and the time to do it is before you create the application's agents. Order matters in practice: an agent that names an MCP server can't be saved until MCP is set up, and an agent with the default toolset runs without web tools, with no error, until web tools are set up.